Property value and property characteristics are handled by separate tools in Cotality's MCP server for Claude. For a property's value, the listed tool is `pv-get_property_value`. For a property's characteristics, it is `pd-get_property_characteristics`. Both names appear in the tool list on Cotality's Claude marketplace page, where the `pv-` and `pd-` prefixes contain a single tool apiece.